**How the claude-agent-sdk-python changelog command proceeds, step by step**

In the anthropics/claude-agent-sdk-python repository on GitHub, the custom command `generate-changelog` lives in `.claude/commands/generate-changelog.md` and carries the description "Generate changelog for a new release version". It gives Claude the following procedure for updating CHANGELOG.md, the repository's changelog file.

1. **Gather the material.** Claude reviews the recent commits and merged pull requests since the last release. These supply the content for the new version's entry.
2. **Place the entry.** A new section for the new version goes at the top of CHANGELOG.md, right after the '# Changelog' heading.
3. **Match the format.** Claude follows the format that CHANGELOG.md already uses, with sections like these:
   - Breaking Changes (if any)
   - New Features
   - Bug Fixes
   - Documentation
   - Internal/Other changes
4. **Leave out what does not apply.** Only the sections that are relevant, judged by the actual changes, are included.
5. **Write for users.** The command asks for "clear, user-focused descriptions".
6. **Commit.** After CHANGELOG.md has been updated, Claude commits the changes with this message:

```
docs: update changelog for v{new_version}
```

The placeholder `{new_version}` stands for the version that the new changelog section describes, and the letter `v` comes directly before it.